**Where does Claude Science put my output on a remote control machine? I see two similarly named folders in my home directory.**

They hold different things. When you connect a machine to Claude Science with remote control, setup asks where to save your results. Pressing Enter uses `~/claude-science-work`. You can instead enter a new folder, which should be outside your data folders.

The other folder, `~/claude-science`, is where reports and exports stay, whichever results folder you chose. On Linux, copies of finished files stay in `~/claude-science` too. So look in the folder you picked at setup for results, and in `~/claude-science` for reports and exports.